Passing text from .NET into a native function takes two steps in a C++/CLI wrapper: turn the managed `String^` into a `std::wstring` or `std::string`, then hand over the result of `.c_str()`. The Zoom plugin's Windows Video SDK guide describes the `std::string` version as the UTF-8 conversion. With `<msclr\marshal_cppstd.h>` included, the function that performs either conversion is `msclr::interop::marshal_as`.

```cpp
#include <msclr\marshal_cppstd.h>

// Managed String^ → Native std::string (UTF-8)
void SetNameUtf8(String^ name) {
    std::string nativeName = msclr::interop::marshal_as<std::string>(name);
    m_pNative->setNameUtf8(nativeName.c_str());
}
```